# Two support tickets: resend, reinstall, or repoint the Claude Code VS Code extension

**Ticket one.** Mateo sends a prompt in the Claude Code extension for VS Code and sees `The connection to Claude Code ended. Your message may not have been processed. Send it again.` He asks whether to reinstall the extension.

The first step here is to resend. The extension delivered his message to the `claude` process, and the connection closed without an error before the process acknowledged or finished it, so the extension can't tell whether it was processed. His next message starts a fresh `claude` process that resumes the conversation. If the notice repeats, he should run `claude` in a terminal in the same project, where a failure that keeps ending the process usually reproduces with its real error message. Before v2.1.336 he would have read `The connection to Claude Code ended before this message completed — it may not have been processed, so please send it again.`

**Ticket two.** Aiko's extension reports that the Claude Code program for her computer could not be found, naming the build she needs. Her fix depends on one detail. If the message also says which build the extension holds, she has the package for another platform and should install the one made for the build her computer needs. If it doesn't say, she should reinstall the Claude Code extension from her editor's Extensions view.

Aiko mentions that she has a separately installed `claude` binary. That gives her another option in either case: set `claudeCode.claudeProcessWrapper` to that binary instead.